Someone who wants to administer LeanData pools, manage meetings or audit routing by typing requests to Claude in ordinary language can add a plugin from the Claude marketplace for that purpose. The connection reaches both LeanData Orchestration and LeanData Scheduling. That plugin is called the LeanData MCP, and its listing summarizes it with the line "Run LeanData conversationally."